An external auditor receives a workbook named `presync.xlsx` from a client that uses Tres Finance, and he needs to know where to look. The file is a presync report, which shows how an organization's current ERP rules map transactions to accounts in its chart of accounts (COA), the list of ledger accounts. According to the tres-erp-rule-suggestions skill in the TRES Finance plugin for Claude Code, the XLSX has two sheets, `Chart of Accounts Summary` and `raw_data`. The skill names six key columns: `Is Well Configured?`, `COA Mapping Rule`, `Chart of Account Name`, `Line Amount Type`, `Debit` and `Credit`. The distribution of `COA Mapping Rule` values shows which rules are active and how much falls to the default, while debits and credits per account help check that the entries make accounting sense.